**Three steps before the first Managed Agents call in Ruby**

On a fresh machine, Ruby needs a little preparation before it can work with Claude Managed Agents. First, `gem install anthropic` adds the SDK. Second, the script loads it with `require "anthropic"`. Third, `Anthropic::Client.new` returns the client object. From there, each Managed Agents resource is found under the beta namespace:

```ruby
require "anthropic"
client = Anthropic::Client.new

client.beta.agents        # agents
client.beta.environments  # environments
client.beta.sessions      # sessions
```